Get Connector Request Block, in the Claude API's beta Connectors API, retrieves an organization's block on one directory connector. Its example 200 response has a `created_at` timestamp, a `type` of `"connector_request_block"`, and a nested `directory_connector` object:

```json
{
  "created_at": "2019-12-27T18:11:19.117Z",
  "directory_connector": {
    "id": "id",
    "description": "description",
    "directory_url": "directory_url",
    "name": "name",
    "type": "directory_connector",
    "url": "url"
  },
  "type": "connector_request_block"
}
```

The API is available to Claude Enterprise organizations only, and not to Claude Platform (Claude Console) organizations or organizations with HIPAA readiness enabled.